**Writing one handler for ``a `tool_result` that holds a `tool_reference` block``. Can it always just filter the blocks out and resend?**

It needs three branches, because this Claude Messages API fix depends on the async call's result:

* **First result:** Once the tool has finished, send one final result in its place with only the `tool_reference` blocks.
* **Progress update:** Remove the blocks, and drop the result if nothing remains. If the `user` message is then empty, don't send the request. Send the call's next result when it's ready.
* **Late result that ends the call:** Remove the blocks. If no `content` remains, add short text that says how the call ended.

Claude doesn't receive what you remove. If it might need those blocks, turn that call into an ordinary call instead.